Task-level aggregation is the rule for building a Claude API cost baseline out of logged `usage` objects, the token counts an application records for its calls. All requests that belong to one task are grouped and their costs added together, so the result is a cost per task rather than a cost per request. This matches the unit in which Claude API spend is optimized, cost per completed task, under which extra turns and retries count toward the task that needed them.